# Exercise: a working-hours rule enforced with Inference hooks

**Setup.** A company uses Inference hooks as a policy engine, which means its AI security server (the HTTPS endpoint that returns allow or deny for governed requests) applies the company's own rules before inference. Model allowlists and project-scoped restrictions are other rules of this type, and the same stream of requests can supply prompt telemetry at the moment of use. Here the server denies every governed request after 19:00. The company is a Claude Enterprise organization, and its Primary owner configured the hook, since `organization:manage` belongs only to the Owner and Primary owner roles.

Decide whether the rule can stop each event at 21:00, then check the answer.

1. **A prompt in Claude for Microsoft 365.** Yes. One hook governs conversations across all the organization's Claude products, among them claude.ai, Cowork, Claude Code, Claude Tag and Claude in Chrome, on the web, desktop, mobile, CLI or Slack. File checks (beta) cover less.
2. **Code Review (research preview) reviews a GitHub pull request.** No, that run isn't governed.
3. **A developer runs `/code-review` locally in Claude Code.** Yes.
4. **Claude Approvals (beta) runs a repository's custom classifier on a pull request.** No. The pull request content, classifier prompt and tool calls aren't sent to the endpoint.
5. **A user types instructions and uploads a file to create a smart report.** Yes for what the user types or uploads. The model calls Anthropic makes to build the report are not governed.
6. **A backend job calls the API through a Claude Platform organization.** No, those organizations are out of scope. Inference hooks are also unavailable on Amazon Bedrock and Google Cloud.